Every time a new property survey arrives, an engineer at a land-mapping company rebuilds the container image with that survey baked in, just so the agent can read it. The agent uses Claude Managed Agents (beta), and each session gets its own self-hosted sandbox, launched by a script that `ant beta:worker poll --on-work` calls after claiming work.

Staging the files at launch replaces the rebuilds. Anthropic mounts nothing into self-hosted sandboxes, so the engineer follows three steps:

1. Put a reference to the survey, such as its S3 path, in the session's `metadata` field.
2. In the spawn script or `--on-work` handler, call `GET /v1/sessions/{session_id}` and read `metadata`. This call is needed because the claimed work item holds the session ID and omits the metadata.
3. Copy the survey into the working directory before any tool runs.